**Synchronizing more than tools in MCP**

Staying in sync with a Model Context Protocol (MCP) server involves more than tracking its tool list, because tools are only one of the MCP primitives. Comprehensive real-time synchronization between clients and servers is possible because the approach used for tool changes, in which the server informs a subscribed client that something changed, also applies to other primitives. That approach is the MCP notification pattern. Under protocol version 2026-07-28, change notifications are opt-in and carry no delivery guarantee, so clients should poll as well.